Priya is building a Linux program that has to enter a live video call under its own name, and she wants to know which details to hand over. The video-sdk/linux skill, part of the partner-built Zoom plugin in the anthropics/knowledge-work-plugins repository, shows the pattern for the Zoom Video SDK for Linux, a C++ library. She fills a `ZoomVideoSDKSessionContext` with the session's name, its password, a user name and a JWT token, then passes it to `joinSession` on the SDK object that `CreateZoomVideoSDKObj()` returned.

```cpp
ZoomVideoSDKSessionContext session_context;
session_context.sessionName = "session-name";
session_context.sessionPassword = "password";
session_context.userName = "Linux Bot";
session_context.token = "jwt-token";

IZoomVideoSDKSession* session = video_sdk_obj->joinSession(session_context);
```

The call returns an `IZoomVideoSDKSession*`. The skill says the JWT is generated with Zoom Video SDK credentials from marketplace.zoom.us.